**Customizing commit and PR bylines in Claude Code**

A Claude Code user who wants to change the byline on commits and pull requests has had a dedicated setting for it since version 2.0.62. That setting is named `attribution`, and its introduction left `includeCoAuthoredBy` deprecated. Version 2.0.62 is also the point at which multiple-choice questions began listing the suggested answer first, marked with the label "(Recommended)".